**Ways to end an active goal in Claude Code**

You don't have to remember one exact word to call off a goal, the completion condition that keeps Claude working turn after turn in Claude Code. After `/goal`, any of `cancel`, `none`, `reset`, `off`, or `stop` is treated as `clear`. Be aware of a side effect elsewhere: beginning a fresh conversation also discards whatever goal was active, so a goal doesn't survive running `/clear`.